Olu's e-commerce platform has offered a Claude-powered product description writer for some time, and 80,000 merchants already use it. He plans a weekend job that registers all of them at once so each merchant's requests carry their own identifier, and he wonders whether he'll hit a ceiling.

The job would create user profiles, the opaque IDs a platform assigns to its end customers and sends with every request made for them. The total isn't a problem, since an organization can hold any number of profiles. Speed is the constraint, because creating profiles is rate limited. Before creating profiles for a large number of existing customers, a platform should contact its account team. Olu's first step is that conversation, ahead of scheduling the job.